**Q: Building a mock server for tests. In what order should it emit events for a streamed Claude Messages API response that uses web fetch?**

After `message_start` and any opening text block, reproduce this sequence for the web fetch tool:

1. A `content_block_start` whose block has type `server_tool_use` and name `web_fetch`.
2. A `content_block_delta` of type `input_json_delta`, with the URL in `partial_json`.
3. A pause while the fetch runs.
4. A `content_block_start` carrying the `web_fetch_tool_result` block.
5. The rest of Claude's response.

The first two look like this:

```sse
event: content_block_start
data: {"type": "content_block_start", "index": 1, "content_block": {"type": "server_tool_use", "id": "srvtoolu_xyz789", "name": "web_fetch"}}

event: content_block_delta
data: {"type": "content_block_delta", "index": 1, "delta": {"type": "input_json_delta", "partial_json": "{\"url\":\"https://example.com/article\"}"}}
```

Include a real delay at step 3 so that your tests cover the gap.